A Windows user whose Claude Code deep links (`claude-cli://` URLs) keep opening in a PowerShell or `cmd.exe` window can't rearrange the handler's terminal preference, since the sequence on Windows doesn't change. macOS reuses the terminal of the latest interactive session and Linux honors `$TERMINAL`, but Windows follows its set ranking. The way to move links out of those windows is to install the terminal ranked highest, which is Windows Terminal.